A two-paragraph summary and a review of several hundred files do not deserve the same machinery. In the Claude Managed Agents beta, a workflow run (started by an agent that has dynamic workflows enabled) involves agents that all use tokens, so spending one on the short summary adds cost that the task does not call for. Runs are meant to be kept for work that needs them. The place to draw that boundary is the system-prompt line about starting runs, which should never be unconditional.